**Allowed on paper, still blocked in practice**

Amara administers developer tooling at a game studio. An engineer reports that an MCP server named `github` won't load in Claude Code, even though it appears on the approved list. Amara opens the managed settings and finds the name in two places:

```json
{
  "allowedMcpServers": [
    { "serverName": "github" }
  ],
  "deniedMcpServers": [
    { "serverName": "github" }
  ]
}
```

Here `allowedMcpServers` is the allowlist of servers that users can add, and `deniedMcpServers` is the denylist of servers to block. When both match, the denial wins: a denied server stays blocked in Claude Code even if it also matches an `allowedMcpServers` entry. Adding more allowlist entries would change nothing.

The fix is to remove the deny entry. Because `deniedMcpServers` can go in any settings file, Amara also checks the engineer's user, project and local settings for a matching entry.